**I'm new to self-hosted Claude Managed Agents and trying it with the memory store. How many sessions can be working at the same moment, and can I remove the cap?**

By default, 64 sessions can run a turn at once. The setting is `limits.max_active_sessions` (environment variable `CMA_LIMITS__MAX_ACTIVE_SESSIONS`), and a value of `0` means no limit.

That setting applies only with `store.backend: memory`. If you later switch to `store.backend: postgres`, concurrency is governed by `scheduler.max_concurrent_turns` instead. It limits how many turns one server runs at once and defaults to `128`. It also has a minimum of `1`, so the `0` value doesn't carry over.